An architecture firm's agent reviews building specifications stored in a repository that each project team names in a settings form. The developer fears that a wrong entry will only show up after the agent has spent tokens hunting for files, so all of his error handling sits at the end of the run.

With Claude Managed Agents, the failure comes earlier. Creating a session, which is one run of the agent, resolves its resources. A bad mount, such as a broken `github_repository` mount, surfaces at `sessions.create()`, before any tokens are consumed. He moves the handling to that call and reports the problem to the project team from there.

One limit applies to what a successful call proves. Session creation does not itself provision the sandbox, the container where the agent's tools execute, so success there should not be read as "the sandbox is up."